Dmitri administers Linux servers and writes everything in shell. He wants the model name, spending and elapsed time visible during Claude Code sessions, without switching to another language.

A Bash script for the Claude Code status line does it. The status line is the bar at the bottom of Claude Code that hands a script JSON session data on stdin and shows its output. `input=$(cat)` reads stdin, `jq` extracts the fields, and `// 0` supplies a fallback for null. `printf '$%.2f'` formats the estimated cost as currency.

```bash
#!/bin/bash
input=$(cat)

MODEL=$(echo "$input" | jq -r '.model.display_name')
COST=$(echo "$input" | jq -r '.cost.total_cost_usd // 0')
DURATION_MS=$(echo "$input" | jq -r '.cost.total_duration_ms // 0')

COST_FMT=$(printf '$%.2f' "$COST")
DURATION_SEC=$((DURATION_MS / 1000))
MINS=$((DURATION_SEC / 60))
SECS=$((DURATION_SEC % 60))

echo "[$MODEL] 💰 $COST_FMT | ⏱️ ${MINS}m ${SECS}s"
```

He makes the file executable with `chmod +x` and adds its path as the `command` of `statusLine` in `~/.claude/settings.json`.